**Self-check quiz: exceptions in a Python computer use dispatcher**

All four questions refer to this code for `computer_toolset_20260801`, Claude's computer use toolset on the Claude API. The helpers `capture_screenshot` and `type_text` are the application's own handlers.

```python
def click(coordinate=None):
    if coordinate is None:
        return "clicked at current cursor"
    x, y = coordinate
    return f"clicked at ({x}, {y})"


def handle_computer_action(name, tool_input):
    match name:
        case "screenshot":
            return capture_screenshot()
        case "left_click":
            return click(tool_input.get("coordinate"))
        case "type":
            return type_text(tool_input["text"])
    raise ValueError(f"Unknown or unimplemented member: {name}")
```

The caller, `process_tool_calls(response: Message) -> list[ToolResultBlockParam]`, sets `failed = False` before its loop and runs each block this way:

```python
try:
    result["content"] = handle_computer_action(block.name, block.input)
except Exception as err:
    result["content"] = f"Error: {err}"
    result["is_error"] = True
    failed = True
```

**1. A `left_click` arrives with an empty `input`. Is an exception raised?**
No. `coordinate` is optional, `.get` yields `None`, and the handler takes the current-cursor branch, returning "clicked at current cursor". An input of `{"coordinate": [320, 210]}` would unpack into `x` and `y` instead.

**2. What does the dispatcher do with a `scroll` call?**
None of the `match name` cases fits, so it raises `ValueError`. The same happens for any member that is unknown or not yet implemented.

**3. What is sent back for that call?**
A `tool_result` whose `content` is "Error: Unknown or unimplemented member: scroll" and whose `is_error` is `True`. The `failed` variable becomes `True`, which the caller uses to skip later computer actions in that turn while still answering them.

**4. Do off-screen coordinates need a different result format?**
They don't. Out-of-bounds coordinates, a failed screenshot capture and an action that fails to run are all reported with `is_error: true`, `"toolset_name": "computer"` and a short message naming the problem.